**Office hours: a conversation about who does the work in a tool call**

A new engineer building a travel helper on the Claude API brought two questions to a senior colleague.

*"I defined `get_weather` with a name, a description and an `input_schema`. When Claude wants it, does Anthropic call my weather service?"*

No. `get_weather` is a user-defined tool, so the response only carries a `tool_use` block, which is Claude's request to run that tool with a particular input. Your application then has three jobs in order: execute the tool using the input Claude supplied, send the output back in a `tool_result` message, and carry on with the conversation.

*"A user asked about Lisbon and Oslo, and I got two `tool_use` blocks at once. Do I answer them one request at a time?"*

Run both first. Claude can ask for several tools in a single response, and the results all travel back together in one `user` message. Async tools follow the same rule with one twist: a slow call is represented in that message by a running result, and its outcome is delivered in a later message.

*"Then why did the code execution tool need none of this?"*

It belongs to the other family. Server-side tools run on Anthropic's infrastructure, and your side executes nothing. For code execution, which lets Claude run code in a secure, sandboxed container, the whole setup is one entry in the `tools` array:

```json
{
  "type": "code_execution_20260120",
  "name": "code_execution"
}
```

*"Where is its schema?"*

It has none, and you don't write one. Once the declaration is in the request, Claude handles the rest, while `get_weather` still depends on your code every time it is called.